**The mismatch header is often missing on my streams. How else can I find the request where things broke?**

Log your own digest on every request. The Claude API's `anthropic-thinking-prefix-mismatch` header is unpublished and can be missed on streamed responses, so you shouldn't depend on it.

On models with preserved thinking, such as Claude Fable 5.1, a thinking block is bound to three parts of the request. Hash each one on the client: the canonical `system` prompt, the `tools` keyed by name, and the `messages` up to each replayed thinking block.

Then compare the hashes across a conversation's turns. The request where the digest changed is the request after the edit, so you can find the break with no header at all.